**Q: There seem to be two `max_tokens` fields when the advisor tool is involved. Which one limits the advisor?**

The one inside the tool definition. In a Messages API request that uses the advisor tool (beta header `advisor-tool-2026-03-01`), the top-level `max_tokens` places no bound on what the advisor model writes. That matters because advisor output is the advisor's largest cost driver. The tool-level field caps the advisor's total output, thinking plus text, for each call. In Python:

```python
tools = [
    {
        "type": "advisor_20260301",
        "name": "advisor",
        "model": "claude-opus-5-6",
        "max_tokens": 2048,
    }
]
```

Here Claude Opus 5.6 is the advisor, limited to 2048 tokens per consult. This field belongs to the Messages API; the Managed Agents `advisor` setting has no `max_tokens` option.